A public library's catalog has two dates for every book: when it was published and when the library acquired it. A ticket says only "sort results by date." The developer passing it to a Claude Fable 5.1 coding agent wants one sort, not both plus a toggle.

Anthropic's suggested scope prompt for Claude Fable 5.1 coding tasks includes a sentence for this case:

```text
Where the task is ambiguous, implement the reading its wording and the surrounding code most directly support, state that assumption in your summary, and don't build for the other readings as well.
```

The model is told to do three things. It picks the single interpretation best supported by the ticket's words and the code around it. It names that choice in its summary, where the developer can see it and correct it. It leaves the alternative interpretations unbuilt. If the results page already works with publication dates, that is the reading to implement.